Say an effort cut in a Claude app holds its held-out eval score and lowers the bill by more than the agreed margin, yet the effect it was predicted to have never shows up in the measurements. The cut is not adopted, since a candidate needs to pass every check. Prompt edits and model swaps face the same standard. The checks cover quality band, cost margin and mechanism, are pre-registered before round 1 of the cost-reduction search, and go by the name adoption gates.